Zapier connected Claude Cowork to its org database, Slack and Jira in order to surface engineering bottlenecks, according to Anthropic's post of April 9, 2026. The company got back a dashboard, team-by-team analyses and a prioritized roadmap. Product and Design Ops then copied this for themselves, Anthropic reported in its account of how organizations use Cowork.